`message_start` can report a model other than the requested one when server-side fallback is on. Server-side fallback is the Claude API beta (header `server-side-fallback-2026-07-01`) that retries a refused request on another model, called the fallback model. This first event of the stream already carries the fallback model's name in two cases. One is a refusal that happened before any output. The other is a request for which sticky routing is in effect.